A startup's finance lead is reviewing the Claude bill. Much of the spend comes from a nightly job that classifies support tickets, and no one reads the output until morning. She wonders whether work that can wait could cost less.

It can, through Anthropic's Message Batches API, which processes queries asynchronously in groups. Anthropic offers it at a 50% discount compared with standard API calls. The discount applies to both input tokens, the text sent to Claude, and output tokens, the text Claude returns. Anthropic explains the lower price as letting developers take advantage of infrastructure cost savings. Moving the ticket job from standard calls to batches would halve its token cost on both the input side and the output side.